During a design review at a publishing company, an architect notices that no textbook agent design covers everything her editorial team needs. A colleague insists that they must pick exactly one and live with its gaps.

Anthropic's Building Effective AI Agents guide says otherwise: teams "are not bound by the simple architecture patterns," such as single agents, sequential or parallel workflows, and multi-agent systems. Combining patterns strategically, the guide says, can unlock capabilities that single approaches cannot achieve.

That advice carries a condition. It applies when business needs justify the added complexity. The guide's broader recommendation is to start simple, measure everything, and add complexity only when it delivers measurable value. The architect should therefore first identify the business need that one pattern leaves unmet, and then choose a combination that addresses it, such as a sequential workflow with dynamic routing.